Prompt cache hits dropped on a veterinary clinic's stock-reorder agent after a helper function was added. After each call to Claude Opus 5.6, the helper subtracts the tokens used and sends the smaller number with the next request.

The number being edited is `task_budget.remaining`, part of a task budget, the advisory token allowance for an agentic loop (Messages API beta, supported models, header `task-budgets-2026-03-13`). The budget is part of the rendered prompt. A client that decrements `remaining` on each follow-up request invalidates any cache prefix that contains the value. Any other change to the budget has the same cost, since a new value does not match cache entries created under the old one.

This agent resends its full uncompacted history, so it should omit `remaining` and let the server track the countdown. The field serves clients that compact or rewrite history themselves, and they update it only when history is replaced.